**A teammate wrote plain `"none"` for a `url_sources` value in our Claude Managed Agents setup, while I've been writing the object version. My understanding is that they mean the same thing. Do they?**

Yes, they are equivalent. The Claude Managed Agents beta API defines `BetaManagedAgentsWebFetchURLSourceShorthand` as the string form of a `url_sources` value that has no field other than its type. These values say which URLs the `web_fetch` tool may fetch. The shorthand has exactly two members: "all" means `{"type": "all"}`, and "none" means `{"type": "none"}`. The tool filter types "only" and "except" have no string shorthand and are written as objects. Both the user-message setting and the tool filter accept the shorthand, and their responses use the object form.